The value 99.2% appears for Claude Sonnet 5.6 in Spanish and for Claude Fable 5.2 in Swahili, yet the match says nothing about which model is stronger. One number is a share of Sonnet 5.6's English score and the other a share of Fable 5.2's. Valid comparisons run down a single model's column, and even there a difference under roughly 1 percentage point counts as measurement noise. This is how to read Anthropic's zero-shot Global-MMLU table of multilingual results.